**Q: Someone told me to always delete the old MCP tunnel install before building the new one in a Claude Enterprise certificate option change. True?**

Only in one narrow case. Remove the first install early when all three of these conditions hold:

- The second install needs a certificate authority (CA) that isn't on the tunnel yet.
- Another install uses the tunnel's second CA.
- No other install, except added hosts, shares the first install's CA.

If they do, remove the first install's added hosts, then the first install itself, and then set up the second install. If any condition is false, skip early removal. The first install then stays until the second passes the setup page's tool call test.